Anthropic's "Building AI agents for startups" advises keeping humans in the loop where it matters. The article grants that autonomy is powerful but notes that some decisions require human judgment. It therefore recommends designing agents to flag specific situations for approval, rather than having them proceed automatically on everything or on nothing.